"Perform fine-tuning," the third of four steps in adapting Claude to legal summarization, retrains the model on your curated dataset of legal documents and corrected summaries. Retraining adjusts the model's weights and parameters. As a result, Claude adapts better to the specific requirements of your legal domain and improves at summarizing documents according to your standards. This step currently has to be done through Amazon Bedrock, since fine-tuning is available only there.